**During `claude plugin eval`, is my `--allow-tools` list a hard ceiling? The plugin I'm testing includes a mod.**

Not strictly. The `--allow-tools` option is how you grant tools such as `Bash`, `Write`, or `Edit` to the cases in a Claude Code plugin eval run. When the plugin under test contains a mod, that mod can allow a tool call that goes beyond what you granted. The exception is a call that Claude Code's built-in guard blocks; the mod can't let that one through. For a plugin with a mod, then, your grants alone don't describe every call that might be allowed in the run.